**Q: I figured creating user profiles on Claude Platform is an admin operation. Do I have to get an Admin API key first?**

No Admin API key is required. To create and manage user profiles, the records that attribute API traffic to each end customer, use an access token for the organization that serves those customers. The token needs the `workspace:developer` scope, and Workload Identity Federation is one way to obtain it. The credential must also hold the developer role or higher.

Sending a user profile ID on a request has a lower bar. Any credential from that same organization will do, as long as it can call the Messages API.